**Turning off suggested next prompts in Claude Code on desktop**

If you no longer want gray next-prompt text appearing in the Code tab of the Claude Desktop app, one setting removes it for sessions that run locally, over SSH, or in WSL. Open **Settings > Code** or **Settings > Claude Code** and disable **Prompt suggestions**. A session that is already running may keep showing them for now, since the suggestions end for each session when it next starts.